The release script for a mobile puzzle game is supposed to turn commit messages into friendly patch notes. Its author copied a cURL command from an old form-posting job, swapped in the Claude API address and a JSON body, and added his key and the API version. Nothing in the command yet says what format the body is in.

Raw HTTP requests to the Claude API require the `Content-Type` header, and its value is `application/json`. The request body for `https://api.anthropic.com/v1/messages` is JSON, and this header declares it. He adds the line next to the other two headers:

```bash
curl https://api.anthropic.com/v1/messages \
  -H "Content-Type: application/json" \
  -H "x-api-key: $ANTHROPIC_API_KEY" \
  -H "anthropic-version: 2026-10-21" \
  -d '{"model":"claude-opus-5-6","max_tokens":16000,"messages":[{"role":"user","content":"Write patch notes for: fixed level 12 timer"}]}'
```

The value stays `application/json` when the body sets `"stream": true`, even though the response then arrives as Server-Sent Events.